**What each proxy-authorization flag reads**

`--proxy-authorization-command <command>` makes the Claude Code self-hosted runner execute a shell command and send its trimmed stdout, for example `Bearer <token>`, as the `Proxy-Authorization` header value for your egress proxy. It suits a token you generate on demand. `--proxy-authorization-file <path>` makes the runner read a file and send its trimmed contents, which suits a token that another process rotates in place. Both flags require Claude Code v2.1.238 or later, and self-hosted environments are in public beta on Team and Enterprise plans.